**Tabular review in Anthropic's corporate-legal plugin**

Anthropic's GitHub repository `anthropics/claude-for-legal` contains a plugin called `corporate-legal`, aimed at in-house corporate counsel, and one of its skills is `tabular-review`. The skill turns a pile of documents into a table. Each document becomes a row, each data point becomes a column, and every cell is cited to the words in the document that support it.

M&A diligence is the case the skill was built for, for example reviewing a target company's contracts for change-of-control, assignment and MAC (material adverse change) clauses. It also works for any batch review whose end product is a spreadsheet, such as an audit of vendor contracts or a review of a lease portfolio.

Tabular review is a different job from issue spotting. The skill draws the line against another skill, `diligence-issue-extraction`, which "finds the 30 problems hiding in 2,000 documents". Tabular review, by contrast, "answers the same 15 questions about all 2,000 documents". The skill treats both as legitimate, because they answer different questions.

Consistency across rows comes from a type system. The skill's reasoning is short: "Free text drifts. Types hold." Every column therefore receives a type that constrains the format of its answers, so that a column means the same thing in row 1 as in row 200. Seven types exist: `verbatim`, `classify`, `date`, `duration`, `currency`, `number` and `free`.

The skill is also explicit about its limits. It does not stand in for a human reading the document. Each cell it produces is a lead that needs verification, not a finding, and the output is designed to make that verification fast, not to let the reviewer skip it.